Most questions to an astronomy-club assistant are casual, but for telescope-optics problems the app adds a message that changes Claude's effort for that part of the chat. This is per-message effort. The developer's own code retries declined requests on Claude Opus 4.8 or Claude Sonnet 5, and both models lack the feature.

What to do with the effort message depends on the model and on whether the retry sends a credit token to redeem fallback credit:

| Retry | Effort message | Token |
| --- | --- | --- |
| Either model, no token | Leave out | None |
| Claude Opus 4.8, with token | Leave in | Send |
| Claude Sonnet 5, token available | Leave out | Leave out |

If a retry with a token returns a 400 error for the effort message, resend it without the message and without the token.